The `anthropic-workspace-id` header tells the Claude API which workspace a request is for. Programs built on the Anthropic Go SDK must set it when they authenticate with a personal API key or a service account API key that is scoped to the organization. The value to put in the header is the ID of the workspace.